# Troubleshooting Claude Code on Amazon Bedrock: no Haiku usage, no cache tokens

## Background tasks run on Sonnet when you expected Haiku

**Symptom.** You run Claude Code through the Amazon Bedrock Invoke API with no model selected and no pinning variables, and background tasks such as session title generation go to a Sonnet model.

**Cause.** This is intended. Background tasks run on what Claude Code calls the small/fast model, which is normally Haiku-class. Haiku isn't necessarily enabled in every AWS account or region, so on the Invoke API Claude Code hands these tasks to the default Sonnet model. With nothing pinned, that is Sonnet 5.6, such as `us.anthropic.claude-sonnet-5-6` in a `us-*` region, unless your region keeps you on an older version. Sessions that use only Mantle rather than the Invoke API behave differently: their background tasks go to the primary model.

**Fix.** Point `ANTHROPIC_DEFAULT_HAIKU_MODEL` at a Haiku model ID that your account has available:

```bash
export ANTHROPIC_DEFAULT_HAIKU_MODEL='us.anthropic.claude-haiku-4-5-20251001-v1:0'
```

## Cache token counts never rise above zero

**Symptom.** Sessions on Amazon Bedrock keep reporting zero cache tokens.

**Cause.** Prompt caching may be unavailable in the Amazon Bedrock region you use, because it isn't guaranteed in all of them.

**Fix.** Look up the supported models, regions and limits for prompt caching in the Amazon Bedrock documentation at `https://docs.aws.amazon.com/bedrock/latest/userguide/prompt-caching.html#prompt-caching-models`, and compare them with your model and region. The `/status` command in Claude Code shows the region that was resolved.